Staring at a chart of reused tokens, the developer of a wedding-planning assistant tries to work out which part of the prompt changed. The line dropped sharply overnight, and the hope is that the remaining count points at the guilty paragraph.

It cannot. In Claude API prompt caching, reads land only on positions where a previous request wrote a breakpoint, the `cache_control` point up to which a prefix is cached. The `usage` fields therefore reveal that the prefix broke, with `cache_read_input_tokens` collapsing, often to zero, but they do not reveal where.

Two tools localize the exact point. A payload diff compares adjacent request bodies with `cache_control` markers stripped, and the first divergence in the overlapping region is the invalidation point. Cache diagnostics, where the platform has it, compares server-side once every request includes a `diagnostics` object.